Ingrid manages sales for a seed supplier and needs a drop-down list of regions on her dashboard. She doesn't want to type the regions by hand, because they are already in her rows of data.

Anthropic's build-dashboard skill, in the data plugin of the knowledge-work-plugins repository, uses a `<select>` inside a `filter-group` div. It holds only an `all` option at first, and its `onchange` calls `dashboard.applyFilters()` to refilter the dashboard.

```html
<div class="filter-group">
    <label for="filter-region">Region</label>
    <select id="filter-region" onchange="dashboard.applyFilters()">
        <option value="all">All Regions</option>
    </select>
</div>
```

The helper `populateFilter(selectId, data, field)` fills in the rest. It collects the field's unique values with a `Set`, sorts them, keeps the "All" option and appends one option per value.

```javascript
const values = [...new Set(data.map(d => d[field]))].sort();
```

For Ingrid, the `selectId` is `filter-region` and the `field` is `region`.